A help-desk trainer is updating screenshots for an internal guide and sees labels in Claude Desktop that she doesn't recognize, such as Allow tasks and Task retention period. She messages the systems engineer in a hurry, asking whether all their configuration has to be rewritten to match.

It doesn't. In Claude Desktop v19.28495.1 (2026-12-15), some settings in third-party (3P) deployments were renamed to speak of tasks. The new names appeared in three places: the app, the Setup window, and the Admin Console. Allow tasks and Task retention period are two examples.

Configuration keys kept their names. The trainer therefore updates the wording and screenshots in her guide wherever it shows those three places, while the engineer leaves the keys in the organization's configuration exactly as they are.